Tomorrow at ten, a major gifts officer at a children's hospital foundation has coffee with a longtime supporter, Jane Smith. He cannot remember which organizations she is tied to or when she last gave, and he is unsure whether the phone number in his notes is still right. The Blackbaud connector in Claude covers this with constituent profiles, which are the detailed donor records kept in Raiser's Edge NXT. A profile includes contact information, affiliations and giving history. He types:

"Show me the profile for Jane Smith, including her contact information and recent donations."

This kind of lookup suits preparing for donor meetings, reviewing relationships and verifying contact details, which are the three things he needs before the appointment. Claude returns only data that his Blackbaud account authorizes.